# Code review: a write-protection rule in a Python Agent SDK app

The change below aims to stop a Claude Agent SDK agent from writing anywhere under `/secrets` on disk. `disallowed_tools` holds deny rules, which block the tool calls that match them.

```python
options = ClaudeAgentOptions(
    disallowed_tools=["Write(/secrets/**)", "NotebookEdit(/secrets/**)"],
)
```

**Comment 1: the tool name is wrong.** Neither entry does anything. Path patterns belong to scoped `Read` and `Edit` rules, and a rule spelled `Write(path)` or `NotebookEdit(path)` matches no call at all. One `Edit(path)` rule covers every built-in tool that writes files, `Write` and `NotebookEdit` among them, so the two entries collapse into one.

**Comment 2: the anchor is wrong.** In `allowed_tools` and `disallowed_tools`, a single leading slash is resolved inside the session's working directory. `Edit(/secrets/**)` would therefore match a `secrets` folder in the project. An absolute location needs two slashes.

Suggested fix:

```python
options = ClaudeAgentOptions(
    disallowed_tools=["Edit(//secrets/**)"],
)
```

**Comment 3: the corrected rule still has a gap.** With it in place, Claude Code stops Claude's file tools from writing under `/secrets`. It does not reach into programs. If Claude runs a script that opens files on its own, that script can write to `/secrets` regardless of the rule. Closing that route for sandboxed commands takes two more steps: enable Bash sandboxing, and list the path in the `denyWrite` setting.

**Verdict:** changes requested. Merge once the rule reads `Edit(//secrets/**)` and the sandbox configuration is in place.